# Questions and answers: registering Claude for Government for SAML single sign-on

**Which values does the identity provider need?**
A tenant administrator creating the Claude for Government application in the agency's identity provider (IdP) copies two values from the card on the Identity and access page: **Redirect URI / ACS URL** and **SP Entity ID / Audience**.

**Is the ACS URL different from the Redirect URI?**
No. One value serves both protocols. SAML names it the Assertion Consumer Service URL and OpenID Connect (OIDC) names it the Redirect URI. Either way, it is where the provider sends the user back after authentication.

**The provider has no field called SP Entity ID. Where does that value go?**
Labels vary by provider. Look for Identifier, Entity ID or Audience URI. The value is the unique identifier the provider uses to recognize this application.

**What if the provider asks for more than those two values?**
For SAML, **More values your IdP may ask for** lists the remaining details that some providers request.

**Why is there no SP metadata URL on the card?**
The **SP metadata URL** shows up alongside those values only after a SAML connection is saved. Saving takes effect immediately for everyone and replaces any OIDC configuration, so follow it with **Test sign-in**.

**Will members see the provider on every sign-in?**
Sign-ins are redirected to the provider once single sign-on is connected, with one exception. A repeat sign-in from the same browser within a few minutes, such as connecting Claude Desktop right after a web sign-in, may not be redirected again.